A green result from `claude plugin test` doesn't prove that every call a Claude Code mod made was answered, because a `no implementation for` error can stay hidden in a passing test. Any call that hits this error requires a stub, a stand-in for Claude Code registered with `on`. Three calls are exempt and need nothing: `$.session.append`, `$.state`, and `$.ui.invalidate`. Reading the time is not exempt. When `$.clock.now()` reports `no implementation for clock.now`, add `mock.clock(on)`.